An analyst at a city planning office has been copying parts of a long report into separate files by hand so that each part can be searched individually. He wants code to do the cutting.

This is chunking, step 1 of the retrieval-augmented generation (RAG) implementation in the Claude Academy course "Building with the Claude API". The Python code reads the document and splits it into logical sections with `chunk_by_section`, a helper function written earlier in the course:

```python
with open("./report.md", "r") as f:
    text = f.read()

chunks = chunk_by_section(text)
chunks[2]  # Test to see the table of contents
```

Here `report.md` is the course's fictional sample report, and inspecting `chunks[2]` checks the split. The resulting `chunks` go on to step 2, where each gets an embedding, a numeric representation of its text.